**Which Claude API traffic Legacy ZDR reaches**

Legacy zero data retention (Legacy ZDR) is an arrangement under which Anthropic does not store customer prompts or responses at rest once the API response has been returned, except where needed to comply with law or combat misuse. Its scope is defined by endpoint, feature and platform together.

Two endpoints are in scope: the Claude Messages API and the Token Counting API. Coverage on those endpoints is decided feature by feature, according to Anthropic's feature eligibility table. A request sent to `/v1/messages` is therefore not covered merely because of its path. Code execution runs through `/v1/messages`, but the table marks it "No", so Legacy ZDR does not apply to it.

The arrangement also extends beyond the first-party API. Claude Platform on AWS has the same data retention policy as the first-party Claude API, and so does Claude Models on Google Cloud (Anthropic managed). On each of them, ZDR is available on request. Claude in Microsoft Foundry adds conditions: Legacy ZDR is offered there to eligible customers who ask for it, and Anthropic must approve the request.

Model choice is a further limit. The models that Anthropic designates as Covered Models require 30-day data retention. They sit outside Legacy ZDR unless your organization qualifies to use them with zero data retention, and the Legacy ZDR rule is stated separately for each of those models.